**Renewal messages `setup did not finish the change to a new CA` and `run init first`**

`setup did not finish the change to a new CA` and `run init first` are log messages with which a server certificate renewal for a Claude Enterprise MCP tunnel asks for setup to run. The fix depends on who created the certificate authority (CA). If the setup component created it, run setup with a new token. If you created it, run setup again, which needs no token. Afterward, repeat the renewal; it skips if setup issued a new certificate.